**Deciding whether users or administrators install plugins**

Unless a plugin marketplace entry says otherwise, users of Claude Desktop on 3P pick their own plugins from it, which is the `"available"` behavior. An administrator can switch to automatic installation with `"auto_install"` or `"required"`, subject to a pinned version for some marketplaces. From version 20.3155.0 on, `"by_plugin"` sets a separate level per plugin. All four are values of one field, `installationPreference`:

```json
"installationPreference": "auto_install"
```